**Questions and answers: how `build-agent` protects an owner's time and trust**

*What document sets these rules?*
They come from `reference/capture.md`, titled "Capturing the Task", a file in the `build-agent` skill of Anthropic's Small Business plugin. It directs Claude when an owner wants a task built into a skill.

*Why does it discourage long interviews?*
The file says owners abandon the process halfway through if it feels like filling in a form. Its goal is therefore a complete picture without an interrogation.

*How many questions may Claude ask?*
The maximum is three to five before showing a draft. The file reasons that someone who wanted to save two hours a week will not spend forty minutes specifying a skill.

*Is an early draft likely to be a problem if it is wrong?*
The file accepts that risk. It holds that a wrong draft is easier to correct than a blank page, and that the correction produces better information than the question would have.

*Will Claude always be told to build something?*
No. Two cases call for saying plainly that the task shouldn't be a new skill. A shipped skill such as `invoice-chase` may already cover it, or the task may vary too much to automate. For the second case the file offers this wording:

```
Every one of these seems to go differently. I could build something that
handles the common shape, but you'd still review each one — which is most of
the work. Worth it, or would a checklist serve you better?
```

*What harm does an unneeded skill do?*
The file names two costs. The owner loses trust when the skill fails, and the plugin's router, which interprets plain-English requests, is cluttered for every future request.